**Registration type and tax status in portfolio-rebalance-review**

The portfolio-rebalance-review skill of Anthropic's Claude for Financial Advisors plugin determines whether a custodian account is taxable by looking at its registration type. Individual, joint and trust registrations count as taxable. IRA, rollover IRA, Roth IRA, 401(k) and other retirement registrations count as tax-advantaged. Some registrations indicate neither. For those accounts the tax status stays unknown, and the skill directs Claude to state that to the advisor.